`response.usage` in the Anthropic Python SDK holds the counts for pricing one Claude Opus 5.5 request. List prices per million tokens are $4.00 input, $0.20 cache read (0.05x input; the multiplier differs by model) and $20.00 output. Cache writes count as 0 when `usage.cache_creation` is absent.

```python
client = anthropic.Anthropic()
response = client.messages.create(
    model="claude-opus-5-5",
    max_tokens=1024,
    messages=[{"role": "user", "content": "Hello, Claude"}],
)
usage = response.usage
cache_writes = usage.cache_creation
writes_1h = cache_writes.ephemeral_1h_input_tokens if cache_writes else 0
writes_5m = cache_writes.ephemeral_5m_input_tokens if cache_writes else 0
cost = (
    usage.input_tokens * 4.00
    + writes_1h * 4.00 * 2.0
    + writes_5m * 4.00 * 1.25
    + (usage.cache_read_input_tokens or 0) * 0.20
    + usage.output_tokens * 20.00
) / 1_000_000
```